**Message threads and Resumable Messages**

Message threads are a Claude Messages API feature that gives long-running agents a faster time to first token, especially in long conversations. They do this by sending only the new messages on each request. Resumable Messages is another Messages API feature, and it addresses long responses: it continues a response from the point where it stopped, with a resumption token.